**Reference: Conviso Platform Data Types and Tool Names in the Conviso MCP Server**

The Conviso MCP Server gives MCP (Model Context Protocol) clients read tools for many kinds of Conviso Platform data. The tool names below appear in its Claude marketplace listing and are grouped here by subject.

*Companies, issues and vulnerabilities*
- `get_companies`
- `get_company_info`
- `get_issue`
- `get_issues`
- `get_top_vulnerabilities`

*Projects and assets*
- `get_projects`
- `get_project`
- `get_project_types`
- `get_project_statuses`
- `get_asset`
- `get_assets`

*URL tools*
- `create_project_url`
- `create_issue_url`

*Tickets, requirements, applications and scans*
- `get_tickets`
- `get_ticket`
- `get_requirements`
- `get_requirement`
- `get_project_requirements`
- `get_applications`
- `get_application`
- `get_scan_histories`

Several names come in singular and plural pairs: `get_issue` and `get_issues`, `get_project` and `get_projects`, `get_asset` and `get_assets`, `get_ticket` and `get_tickets`, `get_requirement` and `get_requirements`, `get_application` and `get_applications`. Companies break the pattern, since `get_companies` is listed alongside `get_company_info`. Scan histories have only the plural name `get_scan_histories`.

The stated read coverage is wider than the subjects above. In addition to companies, projects, issues, assets, tickets, requirements, applications and scan histories, the Conviso MCP Server is described as having read tools for SBOM (software bill of materials) and supply-chain components, for the artifacts and executions of AI-pentests, and for threat-model artifacts.